Without any Claude Enterprise organization, a developer can still test reading organization events from the Compliance API's Activity Feed. An organization admin enables the API on a standalone Claude Console test organization, and a new Admin API key queries the feed. This works only for eligible organizations. If `platform.claude.com/data-controls/compliance` returns a page-not-found error or has no **Compliance API** section, self-service enablement is unavailable for that organization.